**Spend cap on the approval page**

The spend cap is an added requirement in Linked billing approvals (Claude Platform OAuth, beta) for apps that are not yet live. On the approval page, where a person selects the Claude organization to link to your app and approves, that same person must set a spend cap for the app. The requirement holds until your app is live.